**Why suggested changes in Claude Code can add up to over 100%**

Percentages beside Claude Code's suggested changes sometimes sum past 100%, and that is expected: one request can be counted in several rows at once. Each percentage, always 10% or higher, measures how much of your recent usage a suggestion applies to rather than the saving it would bring. A row such as `25%  Trim ~/code/api/CLAUDE.md · 49k tokens per request` therefore concerns a quarter of recent usage. These rows make up the Recommendations part of the plan breakdown, which `/usage` displays on Pro, Max, Ultra, Team, and Enterprise plans.